`workspace_id` is the only path parameter of Archive Workspace, an endpoint in the Claude API's beta organization API. Its type is string, and it tells the endpoint which workspace to archive. The value goes into the URL between `workspaces/` and `/archive`:

```
POST /v1/organizations/workspaces/{workspace_id}/archive
```